The reach of `fallbacks`, the request field for server-side fallback (beta on the Claude API), has two boundaries. First, some refusal categories are excluded from the feature. When the requested model or any listed model refuses in such a category, the API returns that refusal and leaves the remaining models untried. Second, the field applies to the one request that carries it. If your tools call models themselves, those calls don't pick up the setting.